`claude_file_id`, as a response field of the Delete file endpoint in the Claude API's Compliance API, is a string containing the ID of the file that was deleted. After a call to `DELETE /v1/compliance/apps/chats/files/{claude_file_id}`, which removes the file permanently, the JSON body includes an entry such as:

```json
"claude_file_id": "claude_file_xyz789"
```

The field shares its name with the endpoint's path parameter.